**Drafting, reviewing and refining in separate Claude API calls**

To record, evaluate or branch on Claude's work between stages, an application can make one API call that produces a draft, a second in which Claude checks the draft against criteria, and a third in which Claude improves it using the review. Because the three requests are distinct, the developer's code can step in after any of them. This draft, review and refine sequence is known as self-correction, and no other prompt chaining pattern is more common with the Claude API.